**Annotated trace: a pushed authorization request in Claude Platform OAuth**

This trace follows an app that asks a customer's administrator to approve billing through Claude Platform OAuth (beta). Angle brackets mark placeholders.

```http
POST /v1/oauth/par HTTP/1.1
Host: auth.claude.com
Content-Type: application/json

{
  "response_type": "code",
  "code_challenge_method": "S256",
  "connection_type": "organization_shared",
  "connection_auth_target": "platform",
  "user_profile_id": "<customer's user profile ID>",
  "scope": "billing:attribution",
  "redirect_uri": "<registered redirect URI>",
  "state": "<random value>",
  "code_challenge": "<challenge>",
  "client_id": "<client ID>",
  "client_assertion_type": "urn:ietf:params:oauth:client-assertion-type:jwt-bearer",
  "client_assertion": "<JWT>"
}
```

**Headers.** `Content-Type` announces JSON because the body is JSON; a form-encoded body with `application/x-www-form-urlencoded` is equally valid. No HTTP Basic `Authorization` header appears, since `auth.claude.com` ignores credentials there and the pushed authorization request (PAR) endpoint can refuse the call. The URL has no credentials either, because those in a query string are rejected.

**First four fields.** These never vary. `organization_shared` means that an administrator approves the connection for an entire organization, and `platform` means that the connection's requests route to the owner of the OAuth app.

**Customer and scope.** `user_profile_id` points to a user profile that represents the customer. That profile lives in the app developer's own organization and must not be archived. The other permitted `scope` value is `billing:attribution offline_access`.

**Response.** The endpoint replies with HTTP 201 and two values, `request_uri` and `expires_in`.

**Next hop.** The back end then sends the person's browser to the approval page with nothing but the client ID and the returned value:

```text
https://auth.claude.com/oauth/authorize?client_id=<client ID>&request_uri=<request_uri>
```